**Q: Are MCP tunnels shared across my whole Anthropic organization? The Create tunnel dialog asked me for a name, and I'm not sure where the tunnel ended up.**

They are scoped to a workspace, not to the organization. On Claude Platform, where MCP tunnels are in research preview, a new tunnel belongs to whichever workspace is selected in the Claude Console at the moment you create it. Yours is in the workspace that the sidebar's workspace picker was showing at the time.

To control this, open the MCP tunnels page (`platform.claude.com/workspaces/default/resources/mcp-tunnels`), choose the workspace you want in the sidebar picker, and only then click **New tunnel**. The limit on active tunnels is counted differently: an organization can have up to 10.